A tidy-minded programmer working on the Anthropic C# SDK cleans up every resource before his method returns. Callers then find that the object he hands back fails as soon as they try to read from it.

The CLAUDE.md contributor guide in anthropics/anthropic-sdk-csharp warns about exactly this: don't dispose, or wrap in `using`, a `CancellationTokenSource`, stream or `HttpResponseMessage` that the returned object still depends on.

While he is in the I/O code, the guide gives him more to check. Reads may return fewer bytes than requested, they stay async, and they take the caller's `CancellationToken`. Library `await`s use `.ConfigureAwait(false)`. Any debugging prints have to go as well, since the SDK's only console output is the existing user-facing warnings on `Console.Error`.